**Avoiding a role spec guessed from a job title**

A spec should reflect what the hiring manager actually says, and loose requirements such as "strong communicator" should turn into signals that can be tested. Claude Cowork handles both when the prompt makes the conversation the deliverable and permits challenges of the kind a good recruiter would raise. The wording that requests the interview before any draft is "walk me through the intake," and the wording that allows the challenges is "push back where I'm vague."